Mateo is building an Android app in which property agents walk remote buyers through apartments on video. Each tour needs its own identifier, and each participant needs a name on screen. He wondered whether these were values to copy from Zoom while setting up.

Neither is. The partner-built Zoom plugin in Anthropic's knowledge-work-plugins repository includes a Video SDK Android reference that marks both variables as "Runtime" and has the app generate them:

- `VIDEO_SDK_SESSION_NAME` is the session/topic id, generated by the app's workflow.
- `VIDEO_SDK_USER_NAME` is the display name in the session, generated from the app's user profile.

For Mateo, the step in his app that sets up a tour produces the value of `VIDEO_SDK_SESSION_NAME`, and the agent's or buyer's profile in the app supplies `VIDEO_SDK_USER_NAME`.